**What does it look like in the response when Claude calls a tool on my remote MCP server?**

With the MCP connector, the beta Messages API feature that connects Claude to remote Model Context Protocol servers without your own MCP client, each call appears as an `mcp_tool_use` content block:

```json
{
  "type": "mcp_tool_use",
  "id": "mcptoolu_014Q35RayjACSWkSj4X2yov1",
  "name": "echo",
  "server_name": "example-mcp",
  "input": { "param1": "value1", "param2": "value2" }
}
```

There are five fields. `type` identifies the kind of block, `id` identifies this call, `name` is the tool Claude used, `server_name` is the MCP server that the tool belongs to, and `input` is an object holding the arguments. When several servers are connected in one request, `server_name` tells you which one a call went to.